`./scripts/link` is a script in anthropics/anthropic-cli that links `ant`, the Claude Platform CLI, against a different version of the Anthropic Go SDK. The CLI is built on that SDK, which is hosted at github.com/anthropics/anthropic-sdk-go. One form of the command points at a copy of the SDK on the contributor's machine:

```sh
$ ./scripts/link ../path/to/anthropic-go
```